Parcha's enterprise compliance solution required lengthy sales cycles, deep integrations and custom implementations for each institution. According to Anthropic's customer case study, the Parcha team started using the Claude Agent SDK for its own engineering workflows, and in doing so realized that this agentic framework could power customer-facing compliance workflows that reach analysts directly.